**Checking whether signing keys are being fetched**

Farida is a site reliability engineer whose team runs an identity issuer registered with its Claude organization. She wants to know whether Anthropic's recent attempts to retrieve that issuer's signing keys have gone well.

The Claude platform's beta organization API defines an object for this, `BetaFederationIssuerPollStatus`. It gives the status of automatic JWKS polling for a federation issuer, where polling means that Anthropic periodically fetches the issuer's signing keys. These fetches happen in the background.

The fields of `BetaFederationIssuerPollStatus` summarize the most recent fetches, so that the health of the JWKS endpoint can be monitored. For Farida, this object is where the recent results of Anthropic's background key fetching are reported, and it is what she reads to monitor her issuer's JWKS endpoint.